**Q: I learned that any breaking change to an MCP extension needs a brand-new identifier. Should we also mint one when we move from Beta to Stable?**

That rule is outdated. It came from SEP-2133, which said every breaking change MUST use a new identifier. SEP-3392, the Model Context Protocol's Extension Lifecycle process (created 2026-09-25), replaced it. An extension's identifier is fixed when the extension is created and does not change when its stage changes, so you keep the same one through Experimental, Beta and Stable.

An extension specification MUST also state which protocol revisions each of its revisions applies to. For a Stable extension, a new identifier is used only when old and new behavior must coexist under one protocol revision.